**"Record does not exist" from an Infor M3 list call**

"Record does not exist" is the error that an Infor M3 list call returns when it finds no matching records. Infor M3 is one of two ERP systems that Anthropic's Claude for Manufacturing plugin connects to, and the plugin's shared file `shared/erp-connectors.md` tells its skills to read this message as *none found*. A skill reports the result as empty, never as a failed check and never as zero, following `absent-is-not-zero.md`. Every other M3 error counts as a failed check, and the skill reports it together with the call that failed.